Before a budget meeting, the in-house counsel at a furniture company is asked which filings and fees fall due over the next half year. In the ip-legal plugin of Anthropic's claude-for-legal repository, typing `/ip-legal:portfolio` with no arguments is equivalent to `--report` and shows deadlines in the next 90 days. They are grouped by urgency: lapsed/grace, due within window, upcoming, agent-managed and unknown. Ninety days is too short for her question, so she widens the window with `--days`, where 30, 60, 90 and 180 are the typical values:

```
/ip-legal:portfolio --report --days 180
```

The portfolio skill tells Claude to always put the work-product header (defined in CLAUDE.md under Outputs) at the top of the report and to always close with the verification caveat, since computed deadlines are reference only.